Claude in Chrome is installed from the Chrome Web Store in a Google Chrome window. Find the extension and click "Add to Chrome," then sign in with your Claude account credentials when prompted. Pin it by clicking the puzzle piece icon and then the thumbtack next to "Claude." Finally, grant the permissions that let Claude interact with your browser. The extension, available on paid plans, is not supported on other Chromium-based web browsers or on mobile devices.